**I'm new to the Zoom plugin in knowledge-work-plugins. Which skills come into play if I want to count billable minutes?**

Three skills are listed as needed in the plugin's minutes-calculation guide, each for a different job. The **zoom-rest-api** skill is there for the Reports API. The **webhooks** skill covers real-time tracking, meaning usage recorded as sessions happen. The **zoom-video-sdk** skill is listed for the Session Quality API, which the guide recommends for measuring Video SDK usage. The guide is a use case in the general skill of the Zoom plugin (`partner-built/zoom-plugin` in anthropics/knowledge-work-plugins), and it deals with usage minutes for Video SDK sessions and Meeting SDK meetings.